A meal-delivery chatbot passes the token for an unfinished Claude turn through a job queue. A cleanup step in the queue trims long strings, and the follow-up request now fails with a 400 error every time.

The chatbot relies on Resumable Messages, the Claude Platform beta enabled by the header `resumption-2026-10-08`, where a resumption token lets a later request carry on a turn. The response is an `invalid_request_error`, and `error.details.error_code` holds `resumption_token_invalid`. The code has two causes: the token is malformed, or Anthropic didn't issue it. A trimmed token fits the first.

The fix is to send the token unchanged. The developer exempts it from the cleanup step so that the value sent is exactly the value received. An expired token is a separate problem and returns `resumption_token_unusable` instead.